**Finding Drive files by phrase, date, name or type**

An exact phrase is found in the Google Drive API v3 by placing double quotes inside the single-quoted literal, using `contains`, the only operator that `fullText` allows. Date filters have six operators (`<=`, `<`, `=`, `!=`, `>`, `>=`), which apply to `modifiedTime`, `createdTime` and `viewedByMeTime`.

```
fullText contains '"exact phrase"'
modifiedTime > '2024-01-01T12:00:00'
mimeType = 'application/pdf'
```

Matching by name or type uses `contains`, `=` or `!=` on `name` and `mimeType`. The google-drive-api skill in claude-tag-plugins lists all of these as terms of the `q` parameter on `files.list`.